**Inject-then-delete: keep the reminder instead**

Inject-then-delete means adding a reminder to one Claude API request and removing it from the next, which alters message history and loses prompt cache. The cache-preserving alternative needs no beta: in the user message, append a text block after the `tool_result` blocks, then leave it there on all later requests.

```json
{"type": "text", "text": "Reminder: run the tests before finishing."}
```

Earlier copies stay in the transcript, so the previous prompt remains an unchanged prefix.